Every night a furniture shop's GitHub Actions job sends thousands of product descriptions to the Claude API for rewriting. The run takes an hour, and GitHub's login token is written to disk only once, at the start. The job uses Workload Identity Federation (WIF), which exchanges that GitHub OIDC token for a short-lived Anthropic access token.

The Anthropic SDK refreshes the access token automatically, and on each refresh it rereads the file named by `ANTHROPIC_IDENTITY_TOKEN_FILE`. A GitHub token expires roughly 5 minutes after issuance, so a file written once goes stale. For any job that runs longer than the Anthropic token's lifetime, rerun the fetch periodically or wrap it in a background loop so the file stays current. The command to repeat is:

```bash
curl -sS -H "Authorization: Bearer $ACTIONS_ID_TOKEN_REQUEST_TOKEN" \
  "$ACTIONS_ID_TOKEN_REQUEST_URL&audience=https://api.anthropic.com" \
  | jq -r .value > "$ANTHROPIC_IDENTITY_TOKEN_FILE"
```